A GitHub `owner/repo` name can be the only way a plugin marketplace lists a plugin. In Claude Desktop on third-party (3P), such a plugin updates only over SSH. Automatic updates for it have two requirements: the firewall must allow port 22 to `github.com`, and the device must have SSH set up for GitHub. Allowing HTTPS to `github.com` is not enough for this kind of plugin.